**Our internal chatbot should stay exactly as it is, while a new coding agent moves to Enterprise Frontier Safeguards. What's the cleanest setup?**

Give the coding agent a workspace of its own and set up Enterprise Frontier Safeguards (EFS) there. On Claude Platform, EFS is in beta and applies to every request in a workspace once it takes effect, so separate workspaces are how you confine it to part of your traffic.

The chatbot needs no changes. Adding a workspace leaves your existing workspaces as they are, along with their Developer API keys. Have the coding agent send the new workspace's Developer API key or workspace ID, since that is what determines which workspace a request uses. The EFS workspace also needs your own bucket, which EFS requires for Sealed Safety Data, the encrypted prompts, responses and model reasoning.